Missing input is an ordinary way for a custom tool to fail: the deploy code finds no `branch` and raises `ValueError("branch is required")`. The failure alone doesn't close the call, because Claude Managed Agents (beta) keeps it open until a result arrives. After catching the exception, the Python client answers the call identified by `call_id` with this event:

```python
{
    "type": "user.custom_tool_result",
    "custom_tool_use_id": call_id,
    "content": [{"type": "text", "text": "Deploy failed: branch is required"}],
    "is_error": True,
}
```

It is a normal `user.custom_tool_result`, marked as a failure by `is_error`.